A conference ended in March, and Omar, who looks after the organizer's backend, is tidying up. The attendee chatbot used a program PDF that he had uploaded to Anthropic. He assumed the file would disappear by itself once the bot stopped using it.

It won't. A file uploaded to the Files API, the part of the Claude API that stores files, lasts until you delete it. In the Anthropic Python SDK, Omar removes it by passing its file ID, the short identifier returned at upload:

```python
client.files.delete(file_id)
```

Here `client` is `anthropic.Anthropic()`. Before running the call, he should be sure that he is finished with the file, because a deleted file can't be recovered. He should also confirm that nothing still sends that ID, since a request naming a deleted file fails with a 404 error.